The permissions steps of the AWS KMS Create key wizard stay empty when you set up customer-managed encryption keys (CMEK) on Claude Platform on AWS. At Define key administrative permissions, choose no key administrators. At Define key usage permissions, choose no key users and add nothing under **Other AWS accounts**. The key policy you wrote beforehand already gives your AWS account full admin control and grants the needed access. At Edit key policy, click **Edit** and swap the entire policy for your own.